Priya runs IT for a design agency. One morning staff report that their desktop apps seem to be using a different cloud project than last week, although no web address in the setup looks different. She wants to know which settings were touched.

The Compliance API activity feed, GET `/v1/compliance/activities`, answers this. When an administrator creates or replaces the organization's Claude Desktop deployment configuration, the feed records a `claude_desktop_deployment_configuration_updated` activity. Its optional `identity_settings_changed` field is an array of strings. Each string is the path of a setting that is not a URL but decides whose provider, project, account, tenant or client members' desktop apps use, and whose value the update added, changed or removed. Priya can filter with `activity_types[]` set to that type. She will see paths only, because the values themselves are never included.